**`override_prompt` in Claude Code Action v0.x and its v1.0 replacement**

`override_prompt` was the v0.x input of Claude Code Action (`anthropics/claude-code-action`) for writing a custom prompt template. It used template variables such as `$PR_NUMBER`, `$REPOSITORY` and `$CHANGED_FILES`:

```yaml
- uses: anthropics/claude-code-action@beta
  with:
    override_prompt: |
      Analyze PR #$PR_NUMBER in $REPOSITORY
      Changed files: $CHANGED_FILES
      Focus on security vulnerabilities
```

The input is deprecated in v1.0. Its replacement is the `prompt` input, where the values come from GitHub context variables such as `${{ github.repository }}` and `${{ github.event.pull_request.number }}` instead of the old template variables.